# Decision guide: which List Events request fits your platform?

The List Events endpoint of the Claude Managed Agents beta returns the events of a session. The request takes a different form on the Claude API, on Claude Platform on AWS and on Google Cloud (Anthropic managed). Two headers stay the same on all three:

```
anthropic-version: 2026-10-21
anthropic-beta: managed-agents-2026-04-01
```

The base URL, the authentication and the way the workspace is identified are what change.

**If you call the Claude API,** send the request to `api.anthropic.com` and put your API key in a bearer header, `Authorization: Bearer $ANTHROPIC_API_KEY`.

**If you use Claude Platform on AWS,** the hostname contains your AWS region:

```
https://aws-external-anthropic.$AWS_REGION.api.aws/v1/sessions/$SESSION_ID/events
```

The request is signed with AWS SigV4, and the workspace is named in a header, `anthropic-workspace-id: $ANTHROPIC_AWS_WORKSPACE_ID`.

**If you use Google Cloud (Anthropic managed),** the workspace goes in the URL path, together with the project and the `global` location. The segment `/invoke` follows, and the usual API path comes last:

```
https://claude.googleapis.com/v1/projects/$ANTHROPIC_GOOGLE_CLOUD_PROJECT/locations/global/workspaces/$ANTHROPIC_GOOGLE_CLOUD_WORKSPACE_ID/invoke/v1/sessions/$SESSION_ID/events
```

Authentication uses the `Authorization: Bearer` header, as on the Claude API, but the token is a Google application-default access token, printed by `gcloud auth application-default print-access-token`.

| Platform | Host | Credential | Workspace ID goes in |
|---|---|---|---|
| Claude API | `api.anthropic.com` | API key as bearer token | Optional `anthropic-workspace-id` header |
| Claude Platform on AWS | `aws-external-anthropic.$AWS_REGION.api.aws` | AWS SigV4 signature | `anthropic-workspace-id` header |
| Google Cloud (Anthropic managed) | `claude.googleapis.com` | Google access token as bearer token | URL path |

Every URL ends in `/v1/sessions/$SESSION_ID/events`, so a client that supports several platforms can share that suffix and the two fixed headers.